**The LLM judge in the Claude Cookbook RAG evaluation**

The judge in the end-to-end evaluation of the Claude Cookbook's Retrieval Augmented Generation (RAG) guide, published July 2, 2024, is a model that grades answers. In the recorded run, Claude 3 Haiku generated answers and Claude 3.5 Sonnet judged them. For each question, the judge compared the Generated Answer with a reference Correct Answer and replied inside `<content>` tags: first an `<explanation>`, then a verdict of `true` or `false` in `<is_correct>`.

```xml
<content>
<explanation>The Generated Answer is completely correct. ...</explanation>
<is_correct>true</is_correct>
</content>
```